**Questions and answers for developers considering Exa with Claude**

*Where is Exa found?*
It appears as a connector in the Claude marketplace on claude.com. The entry is titled Exa, is summarized as "Web Search + Code Docs Search," and offers an "Add to Claude" link, which opens in a new tab.

*What does it offer someone who writes code?*
According to the marketplace listing, Exa MCP, as the description names the product, finds the best code examples and documentation. The stated purpose is to supply "fresh coding context."

*Which places does the code search cover?*
The listing says that Exa MCP "searches billions of GitHub repos, docs sites, and StackOverflow." A developer who wants an example from a repository, a passage of documentation or material from StackOverflow is asking for something from one of the three kinds of places that the listing names.

*How many tools come with the connector, and what are they called?*
Two tools are listed. The first is `web_search_exa` and the second is `get_code_context_exa`. No other tool names appear in the entry.

*Does the listing explain each tool individually?*
It does not. The two identifiers appear as a bare list beneath a general description of Exa MCP. The wording of `get_code_context_exa` echoes the description's phrase "coding context," and `web_search_exa` echoes the tagline's "Web Search," but the entry gives no parameters or usage details for either tool.